# Do this first: five ordering rules for async tools

Several failures in Claude Managed Agents sessions with async tools (beta, header `managed-agents-2026-04-01`) come from doing a valid thing at the wrong moment.

**Change the budget, then answer the call.** When the agent has a lot of unread output, the server can pause scripts. At the session budget's cap, those scripts are ended once none of the thread's calls runs or waits on you. Raise or remove the budget before any open call on that thread gets a result, and before you answer one that waits on you.

**Look for a result, then start the call.** If the server closes a subagent's call or you deny it, a copy of the error result goes to the primary thread's stream, possibly ahead of the call's own event. Skip any call that already has a result. A subagent whose thread is archived might produce no copy.

**Check the status, then define the outcome.** `user.define_outcome` gets a 400 error at `requires_action`. Sent during `running`, it waits for the turn to end, as the outcome evaluation does.

**Send a message, then keep waiting.** On Claude Platform on AWS, a session requires reauthentication 6 hours after the last user event. If an MCP Task (a long MCP tool call) is still going then, the session goes idle with an error and the script loses the result. Send a `user.message` before that point. Place long tasks on the primary thread, since the message doesn't reauthenticate a subagent's thread.

**Open a new session, then start the long task.** On first-party Claude Managed Agents, reauthentication can be required once a session is several days old.